**Top-level fields of the `usage_report` response**

`GET /v1/organizations/analytics/usage_report`, the Claude API's legacy token usage report for Claude Enterprise organizations (API key scope `read:analytics`), answers a successful request with HTTP 200 and a JSON object that has five top-level fields:

- `data`: the array of time buckets
- `data_refreshed_at`: the timestamp of the newest data refresh read, or null
- `has_more`: whether another page is available
- `next_page`: the cursor for that page, or null
- `organization_id`: the ID of the organization

New integrations should call `GET /v1/organizations/analytics/usage` instead of this legacy endpoint.